**Opus executors: excluded from the advisor nudge**

For Opus executors, the mid-conversation nudge is not recommended. The nudge is a brief user message telling an executor model that it has yet to call the advisor, the higher-intelligence model reachable through the Claude API's beta advisor tool (`advisor_20260301`, header `advisor-tool-2026-03-01`). When Anthropic tested it, pass rates for Opus executors fell slightly. The pattern is aimed at Haiku executors instead, where Claude Haiku 4.5 gained roughly 7 percentage points. An agent loop shared across several executor models should leave the reminder out whenever the executor is an Opus model.